A team maintains a desktop agent that reconciles spreadsheets, with `"type": "computer_20251124"` in its `tools` array. It works today, and the team plans to switch to Claude Opus 5.6 by changing only the model name.

That is not enough. An integration of Claude's computer use tool built on `computer_20251124` or `computer_20250124` keeps working without changes on the models listed for its version; for example, `computer_20251124` works with Claude Sonnet 4.6. Claude Opus 5.6 accepts the `computer_toolset_20260801` toolset but not the team's version, so the upgrade has to come before the model switch.

The migration changes should be made together. They include dropping the computer use beta header, changing the `tools` entry, deciding on zoom, handling every `tool_use` block in order, echoing `toolset_name` on results, supporting `repeat` on `key`, resizing screenshots in the application, removing unsupported options and replacing the fine-grained tool streaming header.